**Q: I'm new to Anthropic's legal plugins. What does the cease-desist skill actually do? Does it just write letters?**

It works on both sides of a dispute. The cease-desist skill belongs to the IP Counsel plugin (ip-legal) in Anthropic's GitHub repository anthropics/claude-for-legal, and it has two modes. Send mode drafts a cease-and-desist (C&D) letter, calibrated to the enforcement posture you have configured, when you are asserting your rights against an infringer. Receive mode takes a C&D that someone sent you and triages it into a structured options memo that includes a recommendation.

```
/ip-legal:cease-desist --send
/ip-legal:cease-desist --receive
```